Her team's pull requests tend to be large, and Nisha Zhou, a platform engineer, wants to know which model does the security review and how long it is allowed to run. Two optional inputs of the claude-code-security-review GitHub Action control this. `claude-model` takes a Claude model name; when it is omitted, the action uses Opus 5.6, whose identifier is `claude-opus-5-6`. `claudecode-timeout` is the time limit for the Claude Code analysis, measured in minutes, and its default is `20`.

Nisha keeps the default model but writes it out explicitly, and she raises the limit for her big changes:

```yaml
- uses: anthropics/claude-code-security-review@main
  with:
    claude-api-key: ${{ secrets.CLAUDE_API_KEY }}
    claude-model: claude-opus-5-6
    claudecode-timeout: 30
```